When an organization needs to decide or revise which members one of its own Plugins is for, it sets or changes that Plugin's installation setting. The Claude API handles both actions with a single `POST` request, which applies to the entire organization or to one RBAC Group:

```
POST /v1/organizations/plugins/{plugin_id}/installation_settings/{target}
```

This endpoint for organization-owned Plugins is named Set Plugin Installation Setting.